**Q: Once the user has answered every question in my interactive command, best practice is to just execute right away, isn't it? They already told me what they want.**

Not according to the command-development skill in Anthropic's plugin-dev plugin. Its user-experience guidance for interactive Claude Code slash commands says to confirm actions by summarizing them before executing.

Four other practices accompany that one. A command should set expectations by telling the user what to expect, and explain why so that the user understands the purpose. It should provide defaults by suggesting recommended options. It should also allow an escape, letting the user cancel or restart.